**Ordering rule for user text after `end_turn`**

The ordering rule covers a user who writes while a Claude API application awaits async tool results after Claude ended its turn. If a result is ready, its `tool_result` block precedes the user's text in the same message; several such blocks can be in any order among themselves. Claude Haiku 5.5 is the exception: the result goes in a request of its own, and the user's text follows Claude's response. If no result is ready, the user's message is sent as usual and the call stays running.